**Q: Turned on `scope_on_refresh`, later added a scope, and now Claude apps gateway session refreshes fail with `invalid_scope`. Fix?**

Unset `oidc.scope_on_refresh` in `gateway.yaml` if refreshes began failing at `token_endpoint` after you set it. With the key at `true` (Claude Code v2.1.260 or later on the gateway server), the Claude apps gateway resends the sign-in scope list on each refresh-token exchange. An identity provider that granted fewer scopes than requested can reject that with `invalid_scope`, and adding entries to `scopes` while the key is on can trigger this for existing sessions too.

If you do run with it on, consider groups. When sign-in or policy matching depends on groups and the refresh-time id_token omits them, also have the gateway fill them from the userinfo endpoint:

```yaml
oidc:
  scope_on_refresh: true
  userinfo_fallback: true
```